Nadia runs a small catering business and attaches the same supplier price list to a new Claude chat every few days. She has noticed that her messages run out sooner than she would like, and she suspects the repeated uploads.

Projects in the Claude apps fit this pattern. Anything that she will consult more than once belongs in a project, because documents uploaded there are cached for future use. When she asks about the price list again while it is still cached, the cached portions count less against her plan's usage limits than new content does.

She creates a project, uploads the list once and asks her pricing questions there. One caveat applies: caches expire after a period of inactivity, so her first message after a long break counts the content in full again.